Per-model totals in a Claude usage profile mix batched and standard-tier requests into a single line. A developer reading such a line cannot tell how much of the spend has already received the batch discount, and so cannot work out the most that batch processing could still save. The data has to be segmented first. Regrouping it by `service_tier` separates the traffic that batches today from the rest.